Detailed guidance on writing pruning schedules sits unused in an orchard management app. Growers ask when to cut back their pear trees, and Claude answers without it. The guidance is labelled only "tree stuff".

The label is the place to look. An Agent Skill has metadata consisting of a `name` and a `description`, and Claude uses these two fields when determining whether to trigger the Skill for the current task. At startup only that metadata is pre-loaded; `SKILL.md` itself is read once the Skill becomes relevant. That makes both fields particularly critical. They should clearly cover what the Skill does and when it should be used:

```yaml
name: pruning-schedules
description: Writes seasonal pruning schedules for fruit trees. Use when a grower asks when or how to prune.
```

The first sentence of this description states the job, and the second states the occasion.